`github-app-manifest.json`, a file in the `anthropics/claude-code-action` repository, can be used directly to create a custom GitHub App for Claude Code Action, as an alternative to the `create-app.html` Quick Setup Tool. The user visits https://github.com/settings/apps/new for a personal app, or the organization's app settings, finds the "Create from manifest" option, and pastes in the file's JSON content.